File-editing code that dates from Claude Sonnet 4 may still contain a handler for an `undo_edit` command, and that handler should be removed on the way to Claude Sonnet 5.6. Applications that use code execution have an upgrade to make as well, to `code_execution_20260521`. For the editing itself, Claude Sonnet 5.6 takes a single text editor tool version: name the tool `str_replace_based_edit_tool` and use `text_editor_20250728`.